From `high` upward, the effort setting leads Claude Fable 5.2 to think ahead of nearly every reply, a greeting included. Effort controls how much the model thinks and how many tokens it uses, so easy requests at these levels can be slow to start or cost more. Lower the effort for such turns. Prompting is not the fix here: in Anthropic's testing, telling the model to answer directly without deliberating failed to stop thinking at `medium` and above.